**I edited my settings file while the Remote Control server was running, expecting new sessions to pick up the change. Now they fail. Why?**

Claude Code won't start sessions from a `--settings` file that changed after `claude remote-control` started. The terminal running the server shows:

```text
Session failed: Error: The settings file /path/to/settings.json has changed since Remote Control started, so this session did not start. Restart `claude remote-control` to use it as it is now.
```

Decide which version you want. To use the edited file, stop `claude remote-control` and run the same command again. To keep the settings the server started with, put the file's contents back as they were, and if `claude remote-control` has exited, run the command again.